Consistency and nesting sum up the best practices for XML-structured prompts on current Claude models, including Claude 4.6 and later models and Claude Haiku 4.5. Consistency means choosing descriptive tag names and using the same ones from prompt to prompt. Nesting means placing tags inside other tags whenever the content has a natural hierarchy. The standard case is a `<documents>` wrapper in which every item sits in its own `<document index="n">` element, where `n` is the item's number.